"Do we have to say where this access applies, or can that wait?" asks an engineer at a museum audio-guide company, who is templating how build jobs reach Claude. Some jobs belong to one exhibition's workspace, and one job serves them all.

It cannot wait. In Claude Platform's Workload Identity Federation (WIF), a federation rule links an issuer (a registered OIDC identity provider) to a service account, and the Admin API request that creates a rule requires one of two fields. Sending `workspace_id`, such as `wrkspc_01JwQvzr7rXLA5AGx3HKfFUJ`, enables the rule in that workspace at creation. The alternative is `applies_to_all_workspaces: true`.

The engineer's template therefore sets `workspace_id` for the single-exhibition jobs and `applies_to_all_workspaces: true` for the shared one. More workspaces can be added to a rule later through the `/federation_rules/{rule_id}/workspaces` subresource. The create request authenticates with an `org:admin` OAuth token.